An organization reviewing which pages Claude fetched from Excel, PowerPoint, Word, or Outlook sees each address with its query string (a few signature and credential values redacted), but without any user name, password, or portion following `#`. Anything other than an `http` or `https` address goes unrecorded. The words of a web search are visible as well. Claude for M365 delivers both to a custom OpenTelemetry collector as tool inputs, provided the call has a tool span.